**We don't use GitHub anywhere, yet our self-hosted Claude Managed Agents server mentions `github.com` when it rejects a repository. Did our host list fail to load?**

Not necessarily. The wording of that error is fixed: when a repository URL points to a host that `git.allowed_hostnames` doesn't list, the server returns a `400` saying the URL must be on `github.com`, whatever other hosts you have configured.

Read it as "this host isn't on the allowlist." Compare the URL's host with your entries character by character, since matching is exact, has no wildcards, and doesn't cover subdomains. Check the port too: an entry allows 443 or the single port it names. If you recently edited the settings file, confirm that the servers were restarted.